Blaxel, Daytona, E2B, Modal, Namespace, and Superserve all publish guides for using their platforms as Claude Managed Agents self-hosted sandboxes, the beta feature in which Anthropic runs the agent while tool calls execute on infrastructure you control. Each guide is the provider's own:

- Blaxel: https://docs.blaxel.ai/Tutorials/Claude-Managed-Agents
- Daytona: https://www.daytona.io/docs/en/guides/claude/claude-managed-agents
- E2B: https://e2b.dev/docs/agents/claude-managed-agents
- Modal: https://github.com/modal-labs/claude-managed-agents-modal-sandbox
- Namespace: https://namespace.so/docs/integrations/claude
- Superserve: https://docs.superserve.ai/integrations/managed-agents/claude-managed-agents